Blurring a background, replacing it with an image and clearing it again all go through one call in the Zoom Video SDK for Web. Before making that call, an app should confirm that the feature is available; the Zoom plugin's video-sdk/web skill tells developers always to test `stream.isSupportVirtualBackground()` first, where `stream` comes from `client.getMediaStream()`. Passing `'blur'` then gives the blur, an image URL gives the custom backdrop, and `undefined` switches the effect off. The call that takes these three kinds of argument is `stream.updateVirtualBackgroundImage()`.

```javascript
if (stream.isSupportVirtualBackground()) {
  await stream.updateVirtualBackgroundImage('blur');
}
```